A recipe-video publisher is spread over AWS, Google Cloud and Azure after years of separate team decisions. The developer connecting those accounts to Anthropic needs to know whom to ask for help on each cloud.

Linking a cloud account in Anthropic's Verification Portal includes a short setup that an admin of the cloud account runs to grant verification access. The admin differs by cloud:

- **AWS:** an account admin
- **Google Cloud:** a project owner
- **Microsoft Azure:** a directory admin and a subscription owner

Azure is the one with two roles, so the developer should identify who holds each before starting. The developer doesn't need to be the cloud admin, since the commands can be sent to that person. On Anthropic's side, the person linking needs to be Admin in the Claude Console, or Owner or Primary Owner on a Claude Team or Claude Enterprise plan.